The Valuation Football Field is one of four mandatory charts in Task 4 (Chart Generation) of the initiating-coverage skill, part of the equity-research plugin in Anthropic's financial-services GitHub repository. It compares the price-per-share ranges that different valuation methods produce. The chart carries the title "Figure 32 - Valuation Football Field", and the skill's sample code writes it to disk as `chart_32_valuation_football_field.png`. The other three mandatory charts cover revenue by product, revenue by geography and DCF (discounted cash flow) sensitivity.